**Just-in-time provisioning of Claude Console users (Claude Platform on AWS)**

Just-in-time provisioning means that Claude Platform on AWS creates a person's Claude Console user when they first sign in from the AWS Console. AWS IAM manages access, so the Console's **Members** page is not applicable to these organizations. After sign-in, the bottom-left of the sidebar shows an **Account managed by AWS** indicator, and the Console is scoped to the Claude Platform on AWS organization.